**Deprecated request parameters: two ways they stop working**

A deprecated Claude API request parameter is one that Anthropic is phasing out because it no longer applies to current models. It can stop working by either of two routes. First, a new model can reject it. Second, a new API version can remove it, and that removal holds for every model. `temperature` has taken both routes: Claude 4.7 and later models reject non-default values on API versions before `2026-10-21`, and version `2026-10-21` removes it.